**Limiting what Claude Code can touch**

When something has to stay out of reach, such as a file that must never be read, the limit needs a control that Claude Code applies from configuration and doesn't leave to a model's judgment. The deterministic controls for access are deny rules and managed settings. Auto mode's classifier also influences what gets touched in a session, but it falls in the non-deterministic category.